**I'm writing my own stream parser for the Claude API. What events make up a thinking block?**

The block starts with empty fields, receives `thinking_delta` events, gets a single `signature_delta`, and then stops. With `display` set to `"summarized"`, it looks like this:

```sse
event: content_block_start
data: {"type":"content_block_start","index":0,"content_block":{"type":"thinking","thinking":"","signature":""}}

event: content_block_delta
data: {"type":"content_block_delta","index":0,"delta":{"type":"thinking_delta","thinking":"Compare both orders, then add tax."}}

event: content_block_delta
data: {"type":"content_block_delta","index":0,"delta":{"type":"signature_delta","signature":"EqQBCgIYAhIM1gbcDa9GJwZA2b..."}}

event: content_block_stop
data: {"type":"content_block_stop","index":0}
```

Handle `redacted_thinking` blocks, which hold encrypted data for reasoning redacted for safety, on a separate path. Such a block is delivered complete in `content_block_start`. An estimated token count may come after it, so your parser should allow for that event even though the block has no text field.